**How does the Claude Code example test for self-hosted environments know that Claude replied? And is its time limit something I should keep?**

It polls a file. A Stop hook on the runner writes each turn's final reply to `$E2E_REPLY_DIR/<session_id>.txt`, and the script checks that file once per second for the expected sentinel phrase, the exact string Claude was asked to say:

```bash
if [ -f "$f" ] && grep -qF -- "$expect" "$f"; then
  return
fi
```

In this check, `$f` is the reply file and `$expect` is the phrase. If the phrase hasn't appeared after 90 seconds, the script prints the directory contents and the file, if it exists, then exits with status 1. Treat 90 as a starting point and tune it to your environment's cold-start time. Self-hosted environments are in public beta on Team and Enterprise plans.